# True or false: five claims about the Safety Cases API

The Safety Cases API is a beta API that lets an organization's tools list Safety Cases from Anthropic, read their flagged messages, and respond. Each claim below is followed by its correction.

**"We have seven business days from when we notice the case."** False on both counts. The period is 7 calendar days, and it starts at the Safety Case's `created_at` timestamp.

**"We can send a preliminary response and refine it before the deadline."** False. A response closes the Safety Case, and it can't be changed afterward. Finish the investigation, then send one request.

**"An API response overrides one that a colleague sent earlier as a file."** False. Neither route outranks the other. Anthropic counts the first response that it receives, whether that came through the API or as a file.

**"If the messages were harmless, we put `benign` in `policy_categories`."** False. Both `benign` and `undetermined` return a 400 error in that field. A team that found no violation sets `determination` to `no_violation` and either leaves `policy_categories` out or sends an empty list.

**"On Claude Platform on AWS we can read flagged messages as fast as we like, and pass a user profile ID when one applies."** False. On Claude Platform on AWS, and equally on Claude Models on Google Cloud (Anthropic managed), the organization gets 40 message reads per minute and receives a 429 error for reads over that rate. On those two platforms, a message read that includes the `anthropic-user-profile-id` header fails, and messages sent with a user profile can't be read through the API.